**Q: My user's Zoom access token has expired. How do I renew it?**

Use the refresh token that came back with the original User OAuth 2.0 code exchange. According to the Zoom plugin's Authentication Guide, in Anthropic's `knowledge-work-plugins` repository, the refresh is a POST to `https://zoom.us/oauth/token`:

```bash
curl -X POST "https://zoom.us/oauth/token" \
  -H "Authorization: Basic $(echo -n '{clientId}:{clientSecret}' | base64)" \
  -H "Content-Type: application/x-www-form-urlencoded" \
  -d "grant_type=refresh_token&refresh_token={refreshToken}"
```

The endpoint and headers match those of the code exchange: Basic auth built from the base64 of `clientId:clientSecret`, and `Content-Type: application/x-www-form-urlencoded`. The body differs, with `grant_type=refresh_token` and the token itself in `refresh_token`. The guide lists access tokens at 1 hour and refresh tokens at 15 years.